Switching a valuation between Bear, Base and Bull cases can hinge on a single cell. In the formula below, a value of 1 in `$B$6` returns the Bear cell, 2 returns the Base cell, and anything else returns the Bull cell:

```
=IF($B$6=1,[Bear cell],IF($B$6=2,[Base cell],[Bull cell]))
```

Each case sits in its own block, with assumptions spread across the projection years from left to right, and the references must be checked against the right block. This design is specified by the dcf-model skill, the Discounted Cash Flow builder in Anthropic's financial-services repository.